A nightly Python script summarizes customer surveys with help from a remote survey server. It picks pieces out of each response by position, and it breaks on some runs because the first slot doesn't always hold the same kind of item.

Position is unreliable with the MCP connector (beta), the Messages API's link to remote Model Context Protocol (MCP) servers. Under the `mcp-client-2026-09-15` or `mcp-client-2026-11-21` header, a response can begin with `mcp_tool_listing` blocks, which record the tools of each server the API asked. When the API didn't ask, as with a pinned toolset, no such block appears.

Check each block's `type` and stop reading `content[0]`. With `first` as the response from `client.beta.messages.create` for an unpinned toolset:

```python
listing = next(block for block in first.content if block.type == "mcp_tool_listing")
```

Locate an `mcp_tool_result` block, which holds a tool's output, by its `type` too.